A coding bootcamp gives students automatic feedback on homework through a single Claude Sonnet 5 call. There is no second pass, and instructors want students spared from comments on variable names. Their prompt says "mention only important problems," yet nobody has defined what counts as important.

For Claude Sonnet 5 to filter its own code-review findings in one pass, the prompt should give a concrete reporting threshold in place of qualitative words such as "important." Claude Sonnet 5 might follow a stated bar closely and leave out bugs that it judges to fall below it, so the bar needs to be spelled out. An example threshold:

```text
report any bugs that could cause incorrect behavior, a test failure, or a misleading result; only omit nits like pure style or naming preferences.
```

This line names the consequences that make a bug reportable and limits the omissions to matters such as style and naming.